**We skipped the holdout because our eval is small. The score rose across every repeat run, so can we publish it?**

Keep iterating on it, but don't publish it. When you hill-climb a Claude-powered app against an eval with no held-out set, the cases you score include ones whose transcripts were read to propose changes. Label the per-round scores in the report as **directional**. Your result still means something: an improvement that holds across reps (repeated runs of each prompt) is real signal. Without cases that stayed unread, though, the headline is a number to iterate on and not a number to publish.